Gamma offers three features for staying on brand at scale: brand kits, workspace templates and smart layouts. Gamma's listing on the Claude Marketplace says these keep every deck and doc consistent across an entire organization. Gamma itself is listed there as a visual communication platform powered by Claude.